**Q: Shared Claude project thread links are read-only, and my uploaded files stay hidden from viewers. Correct?**

Correct on both counts. For the thread-sharing beta announced in the Claude changelog on November 13, 2026, people who open the link to a thread from a personal project can only read that thread, and they can't see its attachments. One more condition applies: anyone who opens the link must be signed in. If you share a thread in which you attached a file and discussed it with Claude, a signed-in viewer can read the conversation but cannot see the attached file. Sharing was announced as a beta on Pro and Max plans.